**Keeping an audit trail of Claude for Microsoft 365 activity**

An organization that wants a record of prompts, tool inputs, tool outputs and document references from the Claude for Microsoft 365 add-ins can route that audit trail to infrastructure it runs. Setup involves an endpoint that satisfies CORS (cross-origin resource sharing) requirements and the configuration keys `otlp_endpoint`, `otlp_headers`, `otlp_resource_attributes` and `otlp_attr_max_chars`. The component that receives the data is a custom OpenTelemetry collector.